Two days into comparing a pair of landing pages, a marketer at a company that sells equipment to other businesses sees one version ahead and wants to declare a winner. The new version changed both the headline and the button. The testing best practices in the performance-report skill of Anthropic's Marketing plugin point to several problems with this. Tests should change one variable at a time for clean results, so the headline and the button need separate tests. The success metric should be defined before launch. The required sample size should be calculated before starting, and tests should not be ended early. A test should also run for a minimum of one full business cycle, typically one week for B2B (business-to-business), so two days is too short.